**"Schema-less" as it applies to the bash tool**

The bash tool (`bash_20250124`) in the Claude API is described as schema-less. The term means that the developer supplies no `input_schema`, the field that would otherwise describe a tool's inputs. A schema still exists, but it is built into Claude's model and cannot be modified. It gives Claude two input fields for requesting shell work: `command` and `restart`. The definition sent in a request is therefore just this:

```json
{"type": "bash_20250124", "name": "bash"}
```